The founder of a cooking-school website would like every AI feature to check in with a smarter model. The list: a box that answers one-off questions such as oven conversions, a playground where members choose their own model, and a menu critic whose every reply demands the strongest model.

Claude's advisor tool (beta, header `advisor-tool-2026-03-01`) lets a lower-cost executor model consult a higher-intelligence advisor for strategic guidance, and it is a weaker fit for all three:

- Single-turn Q&A leaves nothing to plan.
- A pure pass-through model picker has users who already set their own cost and quality tradeoff.
- A workload where every turn genuinely requires the advisor model's full capability has no mechanical turns to hand to a cheaper model.

A long, multistep agent that builds a term's lesson schedule would suit it better, since most turns are mechanical and the plan is crucial.